**Decision guide: toolset permission policies before upgrading to Anthropic Terraform provider 0.2.0**

Version 0.2.0 (2026-12-15) changed what it means when a toolset on `anthropic_beta_agent` has no `permission_policy` in the configuration. Earlier, a deleted line stayed in force, and a later edit to `tools` reset the policy without the plan saying so. Now an omitted policy means the default:

- `agent_toolset_20260401` defaults to `always_allow`.
- `mcp_toolset` defaults to `always_ask`.
- A tool that the configuration lists in `configs` takes the policy of its toolset's `default_config`.

**Does the configuration leave `configs` out?** Nothing changes for those tools.

**Does a policy differ from the default where the configuration writes none, in a `default_config` or on a tool listed in `configs`?** The agent plans one update after the upgrade. For `agent_toolset_20260401` that update loosens the policy to `always_allow`, so read the plan.

**Do you want to keep the policy?** Act before upgrading, in one of two ways: write the policy in the configuration, or list the `default_config` or `configs` that holds it in `ignore_changes`.

**What form does a written policy take in 0.2.0?** Every `permission_policy` is an object:

```hcl
permission_policy = { always_ask = {} }
```

Other writable settings changed from strings to objects in the same release. On `anthropic_beta_agent` and `anthropic_beta_bedrock_agent` they are `model.effort` and `user_input` under `web_fetch.url_sources`, with `inline_agents` under `multiagent` on `anthropic_beta_agent` as well. The change also covers `settings.guest_policy` and `settings.reply_mode` on `anthropic_beta_claude_tag_slack_channel` and `anthropic_beta_claude_tag_slack_workspace`, and `state` on `anthropic_compliance_settings`.